`CLAUDE_CODE_DISABLE_UNCHECKED_ACTIONS_ERROR` is an environment variable that affects the `is_error` flag on TypeScript Agent SDK result messages. Without it, a `success` result can carry `is_error: true` when an entry in its `permission_denials` array has the `auto_mode_unchecked` field. That field, available in Agent SDK v0.3.337 or later, marks a call that auto mode denied without a verdict from its safety check. Setting the variable to `1` keeps `is_error` false in that case.

```bash
export CLAUDE_CODE_DISABLE_UNCHECKED_ACTIONS_ERROR=1
```